**Q: If I bump effort up on a refactoring bot that uses tools, what will I actually see change? It runs on Claude Sonnet 4.6.**

Expect a more talkative and more thorough agent, though none of these changes is guaranteed on every request. Effort, set through `output_config.effort` in the Claude Messages API, controls token spending across the response, including tool calls and the explanations that surround them.

At a higher level, Claude Sonnet 4.6 (like other models that support effort) might call tools more times and lay out its plan before touching anything. It might also summarize its changes in detail and write fuller comments in the code it produces. The extra output costs more tokens. To try it, add this field to the request body:

```json
{"output_config": {"effort": "high"}}
```